**Telling a declined request from an outage**

Mei maintains an internal help tool. Sometimes the model turns a request down, and her app shows "Service unavailable, try again", so colleagues resubmit the same request. She has been searching replies for phrases like "I can't help" to catch this.

The Python Agent SDK signals the case directly on `ResultMessage`, the final message of a run. When `subtype` is `"success"`, `is_error` is `True` and `stop_reason` is `"refusal"`, the model declined to respond. The refusal text is in `result`. If `result` is empty, the text is in the preceding `AssistantMessage`, so her loop should keep the latest one as a fallback.

```python
def refusal_text(msg, last_assistant):
    # msg: ResultMessage, last_assistant: the AssistantMessage before it
    if msg.subtype == "success" and msg.is_error and msg.stop_reason == "refusal":
        return msg.result or last_assistant.content
    return None
```